Claude Sonnet 3.7 had its deprecation announced by Anthropic on October 28, 2025. What was announced for this model was a deprecation, which should not be confused with the retirement reported on the same date. The retirement applied to the Claude Sonnet 3.5 models, and those were the models whose requests began returning an error that day.